Export CSV on claude.ai's spend by project or tag page is available to a role that can view spend by project. The two API sources of project IDs for the beta project tag endpoints ask for something different. The Claude Enterprise Analytics API has to be turned on, and the `read:analytics` scope is required. The Compliance API also has to be turned on, with the `read:compliance_user_data` scope. A key holding that last scope can read every chat, file, and project, so don't put the scope on the key that sets project tags.